**`OverloadedException` and `OverloadedError` are tied to status 529**

`OverloadedException` (Java and PHP SDKs for the Claude API) and `OverloadedError` (Ruby SDK) are raised for HTTP status 529. The class name resembles the `overloaded_error` value of the `error.type` field in the response body, but the SDKs select an error class from the HTTP status and the error code, and `error.type` plays no part. A 503 response whose type is `overloaded_error` therefore reaches the general 5xx handler.

```ruby
begin
  # Claude API call
rescue Anthropic::Errors::OverloadedError
  # status 529 only
rescue Anthropic::Errors::InternalServerError
  # other 5xx, including a 503 with overloaded_error
end
```